Input and output guardrails are extra protections that you add when deploying a Claude chatbot, and they matter especially in customer service. They target three risks: misuse, queries outside the chatbot's scope, and inappropriate responses. Claude already has inherent resilience to these scenarios, so the guardrails act as additional steps that strengthen the deployed chatbot on top of that baseline.